**`/phone/dial_by_name_directory/extensions` in the Zoom Phone API**

`/phone/dial_by_name_directory/extensions` is the Zoom Phone API path for managing the users in the Dial by Name Directory. It accepts three methods: GET lists the users in the directory, POST adds users to it and DELETE removes users from it. The Zoom plugin's Phone reference in Anthropic's knowledge-work-plugins repository records operation IDs that all begin with a capital letter:

```
GET    /phone/dial_by_name_directory/extensions   ListUsersFromDirectory
POST   /phone/dial_by_name_directory/extensions   AddUsersToDirectory
DELETE /phone/dial_by_name_directory/extensions   DeleteUsersFromDirectory
```